`claude_file_uploaded` is an Activity Feed activity that can include the Microsoft Purview sensitivity labels a file had at upload, under `purview_sensitivity_labels`. For files in chats, the Compliance API can also return labels from Get file metadata and in the `files` entries of Get chat messages. The feature is in beta for Claude Enterprise. Some content that reaches Claude only as text has no labels in any of these places; examples are text from Claude connectors and Word or PowerPoint files in a chat with code execution off.